**Slack connector for Claude: search and retrieval**

The Slack connector for Claude can search and retrieve five kinds of Slack content: messages, channels, threads, files, and users. Its listing in the Claude marketplace on claude.com explains why this matters, describing the ability as "giving Claude the context to streamline your work." The connector therefore does more than post to Slack, since it also pulls existing Slack material in for Claude to use.